**Decision guide: which ERP data to trust in Claude for Manufacturing**

The `erp-scope.md` reference in Anthropic's Claude for Manufacturing plugin settles several questions about where reliable data lives in a plant's ERP.

**Which record type answers the question?**
- Part master, standard cost or average cost: `item` and `assemblyitem`, which every skill uses.
- Demand, late orders or shipments for containment: `salesorder` and `itemfulfillment`.
- Supplier history, or heat and lot receipts: `purchaseorder`, `itemreceipt` and `vendor`.
- Lots on receipts and fulfilments: `inventorynumber`.
- Production work orders and closed-job actuals: `workorder`.
- Where stock sits and which locations are this plant: `location`.

**Is a cost field really a cost?**
- If it matches the latest sales order price on every item, it holds a price, and a quote built on it has zero margin. The `onboarding` skill tells Claude to say so and to keep the field out of the cost basis.
- If it is blank on every item, it is recorded as empty rather than missing.

**Where is the part revision?**
- In a field: record its name, such as `custitem_revision`.
- In the item ID: record the suffix pattern. For `PN-10047-A`, that is the letter after the last hyphen. Skills are told never to work out this pattern on their own.
- Outside the ERP: record that it lives on the drawing only.

The choice is read by `quote-build` and by the revision hard stop in `supplier-quote-request`.

**Live connector or export?**
- When both the live ERP and an ERP export are in hand, `data-consolidate` checks how far their keys overlap before joining them.
- If the overlap is low or zero, it asks which one is authoritative, and the reply is recorded in the ERP scope for each entity so that it is asked only once.